`data-studio-bigquery-source` is one of the skills included in Data Studio Skills - Automations.app, a Claude marketplace plugin for Google Data Studio (formerly Looker Studio) dashboards. The skill plans a scoped BigQuery table, view, or custom query for Data Studio. Before that table, view, or query is used, the skill audits IAM and estimates the query cost.